A reply that was cut off and a reply that the model refused need different handling, and the Claude API's Rust SDK (in beta) identifies both in one place. Truncation means `max_tokens` should be raised, and it appears as `Some(StopReason::MaxTokens)`. A refusal appears as `Some(StopReason::Refusal)`, with further information in `message.stop_details`. Both values come from `message.stop_reason`, an `Option<StopReason>` worth checking ahead of `message.text()`.

```rust
use anthropic::types::messages::StopReason;

let message = client.messages().create(&params).await?;
match message.stop_reason {
    Some(StopReason::MaxTokens) => eprintln!("Truncated; use a larger max_tokens"),
    Some(StopReason::Refusal) => eprintln!("Details: {:?}", message.stop_details),
    _ => println!("{}", message.text()),
}
```